**Most of the Core Maintainers who showed up to the meeting were in favor of my MCP proposal, so it's accepted, isn't it?**

Not on that basis. A majority of meeting attendees alone is insufficient under SEP-3398, the Model Context Protocol release cycle proposal accepted on 2026-10-14. Acceptance takes affirmative votes from more than half of all eligible voters, meaning the current Core Maintainer group including Lead Maintainers and excluding emeritus members. Abstentions and absences are not approval. With ten eligible voters, for example, you would need six yes votes regardless of attendance.

Missing the threshold is not automatically a rejection. That outcome needs a majority voting to reject. Otherwise the proposal goes back for revision or later review. The sponsor records the tally, decision, rationale, and follow-up on the SEP PR.